A small studio making a language-learning app changes its Claude tutoring agents several times a week. One developer types every update command by hand and answers each confirmation prompt. He would like a shell script to do this, and he also wants to handle the same chores while working in Claude Code.

The `ant` CLI for Claude Platform fits both wishes: it supports scripting and automation patterns, and it can be used from Claude Code. For resources declared as files, `ant apply` (CLI version 1.30.0 or later) has flags suited to unattended runs:

```bash
ant apply --dry-run .
ant apply --yes .
```

The first command prints the plan and changes nothing. The second applies the project directory without asking for confirmation, and `--yes` is required when there is no terminal. His script should inspect more than the dry run's exit code, because `--dry-run` exits 0 even when the plan is blocked.